The test prompts for a teacher's quiz-writing skill have finished running. She now has a pile of generated quizzes and wonders how she and Claude are meant to judge them together, and whether any numbers will back up her impressions.

The evaluation step of the core loop in Anthropic's skill-creator skill covers both. The skill, from the `anthropics/claude-plugins-official` GitHub repository, tells Claude to evaluate the outputs with the user. That involves creating benchmark.json, running `eval-viewer/generate_review.py` to help the user review the outputs, and running quantitative evals, meaning tests with measurable results.

The review script shows her the results and lets her look at the quantitative metrics. The environment changes some mechanics. On Claude.ai, which has no subagents, the skill says to skip quantitative benchmarking and focus on qualitative feedback. In Cowork, it says to use `--static <output_path>` to write a standalone HTML file.